# Worked Example: Tracing a Failing Test with testdino-runs

This example applies the testdino-runs skill from the TestDino plugin in the GitHub repository anthropics/claude-plugins-community. It shows which TestDino tool the skill's instructions call for at each turn of an imagined session.

A developer opens a new session and writes: "A test is failing on my branch. Which run was it?" No project has been named and no `projectId`, the TestDino project identifier, is known. The skill tells Claude to call `health` at the start of a session in that situation, which is the first step of its preferred flow.

With the project settled, the second step is `list_testruns`, which finds the relevant run. The developer's wording points to two filters, branch and status. The skill's full list of common filters, taken from the TestDino docs, also has time interval, author, commit, environment, browser, error category and tags.

The developer picks one run and asks what happened in it. The third step, `get_run_details`, is for one specific run.

Next comes the question, "What went wrong with this test?" For deeper failure analysis, the fourth step offers `list_testcase` or `get_testcase_details`.

The last message reads: "Has this test failed before? I want the root cause and what to do about it." The developer is now asking for more than a single-run snapshot. The skill assigns `debug_testcase`, the fifth step, to users who want root-cause analysis and recommendations across historical runs.

The order of calls in this session was `health`, `list_testruns`, `get_run_details`, then `list_testcase` or `get_testcase_details`, and finally `debug_testcase`.